**The 2-day limit on `status.last_checked_at`**

`status.last_checked_at` records when the latest daily check that reached a result ran on one of your customer-owned storage buckets. While catching up on missed organization webhook events (Claude API, beta), list your buckets and read it for each bucket that Anthropic's daily check covers. A timestamp more than 2 days old goes to your Anthropic account team. Read `status.healthy` too: `false` means you follow the steps for responding to a storage event, starting with telling the account team at once, one time per failure.